"We already buy our AI access through a cloud vendor," Wen tells her team at a logistics firm. "Can a GitHub coding assistant sign in that way, or do we need a new account?"

For Claude Code Action, Anthropic's Claude Code action for GitHub pull requests and issues, several routes exist. It supports multiple authentication methods:

- the Anthropic direct API, with either an API key or workload identity federation
- Amazon Bedrock
- Google Vertex AI
- Microsoft Foundry

If Wen's vendor is Amazon Bedrock, Google Vertex AI or Microsoft Foundry, her team can authenticate through that provider. A team that goes straight to Anthropic has two options within that route, since the direct API accepts an API key or workload identity federation.